**Questions and answers for MCP Interest Group Facilitators**

An Interest Group (IG) in the Model Context Protocol (MCP) community facilitates discussion and gathers requirements, and its Facilitators provide operational leadership. Working Groups (WGs) are the other group type and produce deliverables. The answers follow SEP-2149, a process proposal created 2025-01-15 whose Final text is a historical record of the accepted design and excludes later changes.

**Do we have to file quarterly updates as WGs do?**
No. Formal reporting requirements do not apply to IGs. An IG should still keep two things current: its charter and its member list.

**Our focus has shifted. Can I simply edit the charter?**
Not on your own authority. As Facilitator you may propose the change, and so may a Core Maintainer, but Core Maintainers must approve it. WG charters follow the same rule, with the Lead or a Core Maintainer as proposer.

**Should the charter restate the meeting and escalation rules?**
There is no need. The governance rules in Part 1 of SEP-2149 bind every group automatically, and the charter is for information specific to your group.

**Must we fill in the template sections marked (WG only)?**
Those sections are required of WGs and optional for IGs. Authority & Decision Rights is one example, and IGs do not need it because they make no binding decisions.

**Who can close the IG?**
Core Maintainers or Lead Maintainers may retire an IG once it is no longer active or no longer needed.

**What happens to our material after retirement?**
The documentation is archived and the channels are marked inactive. A retired WG is treated the same way.